Certain decisions at portal.anthropic.com are out of a company's hands once made: linking one more of its organizations, choosing **Customer use**, and accepting the terms are examples. They arise during setup, after Anthropic approves a company that uses Claude in a vendor's product. A setup button such as **Finish setup** leads to questions on internal or customer use for each organization, then to confirmation of the program requirements and the terms. The entry to open for all of this sits under **Programs** in the Verification Portal and is named **Enterprise Frontier Safeguards**, a program currently in beta.